**Output of the Level 3 re-ranking step**

The re-ranking step in Level 3 of the Claude Cookbook guide "Retrieval augmented generation" (July 2, 2024) has Claude choose among documents that were already retrieved. In the recorded run, which used Claude 3 Haiku for generation and Claude 3.5 Sonnet as judge, the step output document indices separated by commas, such as `0,3,8` or `1, 5, 15`. That text was parsed into a list like `[0, 3, 8]`. It typically picked three documents from a pool of up to 20 candidates, and it returned only `[0]` when a single candidate had been retrieved.